Over the weekend, a backend developer named Sunil switched his Linux desktop from GNOME to KDE, and now the API key he saved no longer works.

In Claude Desktop on third-party (3P), a key saved under GNOME Keyring can't be decrypted in a KDE session, or the reverse. Sunil needs to enter the key again in the in-app configuration window and then restart the app.

Three other changes call for those same two steps. On a Mac, they are needed after the macOS login keychain is reset, and after the Claude Safe Storage item is removed from the macOS keychain. They are also needed after the app is rolled back, because versions earlier than Claude Desktop 4.29.0 send the encrypted text as the key, and the provider refuses it.